Messages API effort, the `output_config.effort` setting that scales Claude's token spending, has a common core of six models across the cloud platforms. Claude Opus 5.5, Claude Opus 5, Claude Opus 4.8, Claude Sonnet 5.5, Claude Sonnet 5 and Claude Haiku 5.5 support it on Amazon Bedrock, Amazon Bedrock (bedrock-runtime), Claude Platform on AWS, Claude Models on Google Cloud (both Anthropic managed and Google managed) and Microsoft Foundry (both hosted on Anthropic and hosted on Azure).